**"Too repetitive" as an upload error**

"Too repetitive" is what the `message` of a `400` says when the content scan refuses an upload to the Claude Enterprise Plugins API over its unpacked size. The trigger is a version whose files together unpack to more than 50 times the size of the archive that Anthropic stores for it, a limit Anthropic can change. The error occurs while content scanning is on. Remove or shorten the offending file, often a log or data file.